**Is there any single failure that could silence every event to my Anthropic webhook endpoint at once?**

Yes, one involves your default workspace's encryption key. If that key encrypts your endpoint's name, description, or signing secret, and the key fails, you might miss every event until it works again. That includes the `external_key.failed` event about that same key, so the alert that would announce the problem can be among the missing.

This applies to organization webhooks (beta, Claude API). Don't read a quiet endpoint as proof that all is well. Alert on the Messages API errors `cmek_key_disabled`, `cmek_key_network_blocked` and `cmek_key_unreachable`, and catch up on missed events at a regular interval.